A mobile developer resumes yesterday's Claude Code conversation, sets the permission mode he wants for today and works for a while. Then he decides to go back to a prompt he wrote yesterday, before the resume. He wonders whether going back will change his permission mode.

The command for going back to an earlier prompt is `/rewind`. Claude Code 2.1.354 changed `/rewind` to keep the current permission mode when the user picks a prompt from before a resume or before a `/branch`. His mode from today therefore stays in place.

One exception remains: a plan mode prompt still turns plan mode on. If the prompt he picks was a plan mode prompt, he ends up in plan mode whatever mode he had set. The change is linked to anthropics/claude-code#104342.